For a coding-bootcamp practice site, a developer tries to begin an agent conversation as the very first call in his Ruby script. He has a model in mind and a prompt, but nothing to put in the session's `agent` parameter.

Claude Managed Agents requires an order: a session needs an agent that already exists. With the Anthropic Ruby SDK, `client.beta.agents.create()` therefore comes before any session is started. In this example, `environment` was created earlier with `client.beta.environments.create`:

```ruby
# 1. Create the agent, once, in setup
agent = client.beta.agents.create(
  name: "Coding Assistant",
  model: :"claude-opus-5-6",
  system_: "You are a helpful coding assistant."
)

# 2. Start a session
session = client.beta.sessions.create(
  agent: agent.id,
  environment_id: environment.id
)
```

His model and prompt go on the agent object. The agent is persistent, so step 1 happens once and its stored ID serves all later sessions.